In the Claude Ruby SDK, `Anthropic::EnumOf` is written with its allowed values in square brackets, as in `Anthropic::EnumOf[:a, :b]`. Used as a field type in a structured outputs model, an `Anthropic::BaseModel` subclass that defines the JSON schema for Claude's response, it produces an enum field whose value is constrained to those listed.

```ruby
class Ticket < Anthropic::BaseModel
  required :state, Anthropic::EnumOf[:open, :closed]
end
```

The `state` field of `Ticket` is limited to the two symbols given. `EnumOf` stands alongside `Anthropic::ArrayOf` and `Anthropic::UnionOf` among the SDK's model definition features.